Gift-card resellers use a checkout vendor's two tools. One screens each purchase with Claude and shows the buyer a single word. The other helps merchants' engineers write whatever integration code they ask for. The vendor wants to know whether both tools can reach the same audience under Enterprise Frontier Safeguards (EFS) on Claude Platform.

They can't. A fraud check where people make a purchase and see only "approved" or "declined" limits both the instructions to Claude and the output, so it is non-promptable. With EFS on Claude Platform, it could serve end customers (the vendor's own customers) who aren't eligible for EFS as well as those who are. The coding assistant is promptable, because people ask for anything and get the code Claude writes, so with EFS it could serve only eligible end customers.